**Q: Installing Claude Code on Windows gives me `The token '&&' is not a valid statement separator`. My coworker got something about `irm`. Is the installer broken?**

The installer isn't the problem; each of you ran the command meant for the other Windows shell. Your error means you are in PowerShell, so run the PowerShell command:

```powershell
irm https://claude.ai/install.ps1 | iex
```

The message `'irm' is not recognized as an internal or external command` means your coworker is in CMD and needs the CMD command:

```batch
curl -fsSL https://claude.ai/install.cmd -o install.cmd && install.cmd && del install.cmd
```

To tell the shells apart before installing Claude Code, look at the prompt: `PS C:\` is PowerShell, and `C:\` without the `PS` is CMD.